An IT manager at an accountancy firm is asked by the tax team to connect a research platform to Claude. Before agreeing, he wants a list of exactly which tools the connection adds.

The platform is Revax, an AI tax research assistant for accountants and professional tax advisers. Its page in the Claude marketplace shows that the Revax MCP, the connection to Claude, provides seven tools:

```
get_conversation
get_excerpt
get_research_progress
list_my_projects
research
search_documents
search_my_conversations
```

The page gives the names without individual descriptions. It does describe what Revax offers overall: full research with citations, document search across the connected knowledge base, retrieval of cited passages, and access to a user's own past research conversations. The manager can record the seven names with that description and then use "Add to Claude" on the Revax page.